`workspace:manage_tunnels` is the scope that a Workload Identity Federation rule must carry for programmatic access, the recommended way for Anthropic's MCP tunnel Helm chart to authenticate to the Tunnels API. MCP tunnels on Claude Platform are in research preview. Under such a rule, the chart's setup component exchanges the cluster's projected ServiceAccount token, retrieves the tunnel token, generates a certificate authority (CA) and server certificate, registers the CA with Anthropic, and saves the results in a Kubernetes Secret. The operator never handles those secrets directly.